The client-side fallbacks middleware was a feature added in `Anthropic.Foundry` 0.7.0, the 2026-06-09 release of the Anthropic C# SDK's Foundry package. It handled fallbacks in the client and was meant for API providers that do not support server-side fallbacks. That version also added support for server-side fallbacks on refusal, so the middleware covered providers lacking the server-side option.